Priority Tier support ends at the model boundary in a migration from Claude Opus 4.8 to Claude Fable 5.2. The older model supports Priority Tier and the newer one doesn't. What to do depends on the organization: if it holds a Priority Tier commitment, it must plan capacity separately for the move to `claude-fable-5-2`. This item appears among the changes from Claude Opus 4.8 and again in the migration checklist for that model.